A demand letter tells a construction firm to respond within two weeks, and Rosa, the paralegal who keeps the legal department's calendar, needs to know which dates actually belong on it.

The deadline triage step of `/demand-received`, a skill in the litigation-legal plugin of Anthropic's claude-for-legal repository, separates three kinds of deadline. The sender's stated deadline is noted, but the skill says it does not bind the recipient. The internal deadline is the date by which the company must decide, often the stated deadline minus 5 business days to leave time to draft and approve. Legal deadlines are statutes of limitations, contractual cure periods and procedural requirements.

The skill tells Claude to flag any legal deadlines that are tight and to calendar them. The triage file Rosa receives lists all three kinds in its deadlines section, with dates.